**If I create a key in one org, what happens with our sister orgs?**

*Each of our business units has its own Claude Enterprise organization. I'm unsure how far something like `write:spend_limits` goes.*

It stays in the organization where you create the key, as most Enterprise Admin API key scopes do. Some background helps: a Claude Enterprise organization normally belongs to a parent organization, and one parent can hold several linked organizations.

Three kinds of scope can reach beyond the key's own organization:

- Compliance API scopes, which on a new key reach all linked organizations only if the key is created at admin.claude.com
- Group scopes (`read:rbac_groups`, `write:rbac_groups`), because linked organizations share the parent's groups
- The audit scope `read:org_audit`, although a new key with it reaches only its own organization